The file `marketplace-considerations.md` is a reference document in the command-development skill of the plugin-dev plugin, kept in the GitHub repository anthropics/claude-plugins-official. It covers Claude Code slash commands meant for distribution through marketplaces, and it closes with a best practices summary. That summary lists fifteen principles, arranged in three groups of five under the headings Distribution Design, Marketplace Success and Quality Standards.